**Do I add advisor tokens on top of the session total?**

*I'm reconciling spend for Claude Managed Agents (beta) sessions that use an advisor. Also wondering whether I forgot a cache setting.*

Don't add them, or you'll count them twice. A consultation's tokens appear in the advisor thread's own usage and are already included in the session's totals. The thread-level figure matters for pricing, because those tokens are billed at the advisor model's rates: for an agent on `claude-sonnet-5-6` advised by `claude-opus-5-6`, consultations are charged at Claude Opus 5.6 rates.

You forgot nothing on caching. Prompt caching on the advisor side is automatic. The `advisor` member of the `multiagent` block has exactly two fields when enabled, `type` and `model`, and no `caching`, `max_uses` or `max_tokens` field.